**Version and beta values when adding a service account to a workspace**

A request that places a service account in a workspace may carry a version string, a list of beta values, both, or neither. The version string, such as `2026-10-21`, travels in the `anthropic-version` header. The list, an array of `AnthropicBeta` values, travels in the `anthropic-beta` header. Both are marked optional for the Claude API's beta organization method Add Workspace To Service Account (`POST /v1/organizations/service_accounts/{service_account_id}/workspaces`).